To see which RBAC groups an invited person will be placed in once they accept, a Claude Enterprise organization can read the response of the Claude API's beta Create Invite call (`POST /v1/organizations/invites`). The group IDs stored on the invite come back as a list of strings, and an invite without groups shows `[]`. The field holding them is `rbac_group_ids` on the `BetaOrganizationInvite` object.